SEP-2148, titled MCP Contributor Ladder, is a Process proposal for the Model Context Protocol (MCP) project, created on 2026-01-15 and now in Final status. It lists specification work as a recognized pathway to advancement that stands apart from writing code. Specification work covers four activities: drafting or refining spec text, authoring or co-authoring SEPs (the project's numbered proposals), participating in protocol design, and compatibility analysis. As a Final SEP, it is preserved as a historical record of the design as accepted, and later changes are not reflected in it.